Priya, a freelance web developer, is wiring Claude into a client's GitHub repository by hand and has reached the point where the workflow needs to prove who is calling Claude. She has both a developer account and a personal Claude subscription and isn't sure which to use.

In manual setup, the Claude Code GitHub Action, which runs Claude Code inside GitHub workflows, authenticates with one repository secret. Priya adds whichever of these two matches how she wants to authenticate:

- `ANTHROPIC_API_KEY` holds a Claude API key created in the Claude Console at platform.claude.com.
- `CLAUDE_CODE_OAUTH_TOKEN` holds an OAuth token that authenticates with a Claude subscription.

She needs only one. If she goes with her Console account, she stores the key under the name `ANTHROPIC_API_KEY`. If she prefers her subscription, she stores the OAuth token under the name `CLAUDE_CODE_OAUTH_TOKEN`.